Three rounds of grading and revision seem too few to the developer of a board-game publisher's rulebook tool, whose checklist is long. She never picked that number and wonders where it comes from.

It is the default of `max_iterations`, an optional field on the `user.define_outcome` event in Claude Managed Agents. That event starts a session on one deliverable, which the harness grades against a rubric after each iteration while the agent revises. Leaving the field out gives 3, and the highest allowed value is 20. Setting it in the Python SDK looks like this:

```python
client.beta.sessions.events.send(
    session_id=session.id,
    events=[
        {
            "type": "user.define_outcome",
            "description": "Write the rulebook as rulebook.md",
            "rubric": {"type": "text", "content": "- Every turn phase has an example"},
            "max_iterations": 8,
        }
    ],
)
```

The kickoff consists of this event alone, without an accompanying `user.message`.